**What the claude-for-msft-365-install sideload scripts write**

The sideload scripts in Anthropic's claude-for-msft-365-install plugin, `sideload-addin.sh` and `sideload-addin.ps1`, install a local Claude Office add-in manifest in a different form on each platform. On macOS the result is a file named `<Id>.manifest.xml` in each Office app's `Documents/wef` folder. On Windows the result is a registry value, named by the `<Id>`, under this key:

```
HKCU:\SOFTWARE\Microsoft\Office\16.0\Wef\Developer
```

In both cases `<Id>` is the add-in identifier read from the manifest.